Whether an owner wants calendar time set aside decides which of two skills in Anthropic's Small Business plugin handles a request about leads. Asking only for leads to be scored or ranked, with no calendar blocks, leads directly to `lead-triage`. Saying "who am I calling today," "block time for calls," "top five to call today," or simply "call list" brings up the skill that prepares the day's calls, which is called `call-list`.